The message-accumulation helper in the Anthropic SDKs collects all events of a Claude Messages API stream into the complete `Message` object. Its name varies by SDK language:

| Language | Helper |
|---|---|
| Python | `stream.get_final_message()` |
| TypeScript | `stream.finalMessage()` |
| Ruby | `stream.accumulated_message` |
| C# | `.Aggregate()` |
| Go | `message.Accumulate()` |
| Java, PHP | `MessageAccumulator` |
| Rust | `.accumulate()` |